**Where "Clicked." comes from**

The confirmation "Clicked." reaches Claude without your driver writing it, so a `left_click` method in Anthropic's TypeScript SDK can be typed `Promise<void>`. Key presses also need no return value, and `input.repeat ?? 1` gives `key` a single press if the count is absent. Reading tools differ: a capture comes back as `{ data, mediaType: "image/png" }` with base64 data (`BetaScreenshotResult`), and the pointer as `{ x, y }` (`BetaComputerCursorPositionResult`). All are methods on the beta class `BetaAbstractComputerToolset20260801`.

```typescript
protected override async left_click(
  ctx: BetaToolsetCallContext,
  input: BetaComputerLeftClickInput
): Promise<void> {
  await this.display.click(input.coordinate, input.text); // display: your wrapper
}
```